# Troubleshooting: `SSH authentication failed` or `HTTPS authentication failed` in Claude Code

**Symptom.** You add or update a plugin marketplace (a catalog Claude Code installs plugins from) that lives in a git repository. The clone stops with `Failed to clone marketplace repository:` and then one of the two lines above.

**Check 1: the repository.** The message doesn't always mean bad credentials. It also appears for a misspelled `owner/repo`, for a repository that doesn't exist, and for a private repository you can't see. Open the repository URL in a browser, or run this in your terminal:

```shell
git ls-remote <url>
```

**Check 2: credentials.** When the repository is correct and you have access, credentials are the cause. Claude Code switches off git's prompts and askpass programs, including one set in `GIT_ASKPASS`, and runs SSH in batch mode. The clone succeeds only with credentials git can obtain without a prompt or an askpass program. If git needed to prompt, the error includes one of these:

- `fatal: Cannot prompt because user interactivity has been disabled`
- `terminal prompts disabled`
- `fatal: unable to get password from user`

*For SSH*, the host has to be in `known_hosts` already, and this command must succeed without asking for a passphrase:

```shell
ssh -T git@<host>
```

*For HTTPS*, your git credential helper needs a token for the host. On GitHub, run:

```shell
gh auth login
gh auth setup-git
```

For another host, store a personal access token in the credential helper. Test it with `GIT_ASKPASS` unset in your terminal:

```shell
unset GIT_ASKPASS
git -c core.askPass= ls-remote <url>
```

**Retry.** Run the add or update again once the check for your protocol passes without a prompt.